With a launch days away, a two-person team wants to try a speed change in their email-reply drafter, which runs on the Claude API. They have no time to build a scored test set, but shipping blind makes them uneasy.

A cheap quality check exists for projects with no eval (a test of output quality): take a sample of real inputs, run them through the old setup and the changed one, and compare the outputs side by side. For this team that means reading both drafts for the same incoming emails.

`/claude-api latency-optimize` suggests this kind of check when a user can't build an eval yet, and an unattended run with a budget and no eval adds the cheapest check the project allows to its timing. The comparison doesn't replace an eval. Results keep the label "quality not checked" and are reported as directions.